**I'm writing one helper that delivers a tool result after we've thrown away a response. What should it branch on first?**

Start with what the trailing `user` message already holds for that call. With async tools on the Claude Messages API, leaving a response out of `messages` means new results go into the message you sent last.

If that message has nothing for the call, add the new `tool_result`. It makes no difference whether the result is running or final.

If a block for the call is already there, you can't add a second one, since a message allows only one result per call. The existing block is then replaced or kept, depending on whether it is the call's first running result or a later progress update, and on the new result's state.